Olu, a platform engineer, maintains a nightly C# job that exports the settings of each Anthropic Workspace into an internal overview page. The job turns known setting values into friendly labels. One morning a row shows the bare word "none" in a storage column, and he cannot tell what to call it.

The column comes from the Workspace field `safeguards_storage`. Anthropic C# SDK 13.23.0 (2026-12-18) added `none` as a value of that field, and it is the value for zero data retention.

Olu moves the job to SDK version 13.23.0 or later and adds a case for `none` to his label table with the text "zero data retention". Any other code of his that branches on `safeguards_storage` and was written before that release needs the same extra case.